Visibility is the Claude Enterprise rollout decision that reads across all the others. In the Claude Academy example, Pluto feeds the Compliance API into its existing security review, sends telemetry to its observability stack, and reads adoption group by group. The record is turned on before members are in, so a question from the regulated Payments & Trust function gets evidence instead of an escalation. The group-by-group reads show whether every unit is on track by quarter's end.